A data scientist tells her admin, Felix, that the company login page accepted her, yet Claude Code then printed `Google Cloud refused this sign-in. Ask your admin to check the Workforce Identity settings.`

The message belongs to in-app Workforce Identity sign-in. She did sign in at the identity provider, but Google Cloud refused to exchange the identity provider's ID token for a Google Cloud token. The checks fall to Felix. On the **Connection** page of the Enterprise Admin Console, he compares **Workforce Identity audience** and **Workforce Identity billing project** with the workforce pool and its provider in Google Cloud. He also confirms that the provider in Google Cloud has the same client ID as the **Client ID** field in **Workforce Identity IdP (OIDC)**.